Hoping to spend less on a greenhouse-automation agent, a developer wonders whether a cheap Claude model and a strong one could share the work, and has sketched a relay, a debate and a round-robin.

Anthropic measured exactly two shapes in which two Claude models can beat one. In the advisor shape, a cheaper executor runs the loop and consults a frontier model on hard decisions; it pays when the capability gap is wide and the executor actually consults. In the orchestrator shape, a frontier model plans and delegates bulk work to cheaper workers; it buys something only when there are many independent pieces to hand off.

Each is an architecture change and must be validated as one, against an eval. A design that routes one conversation between models also inherits the switch costs: a cold prompt cache and, where thinking blocks are unreadable to the new model, lost reasoning.